`build-mcp-server`, the entry skill in Anthropic's `mcp-server-dev` plugin, has a default recommendation for any MCP server that wraps a cloud API: a remote streamable-HTTP server. It scaffolds that server inline instead of handing off to another skill. Remote streamable-HTTP is one of four paths the skill can recommend, alongside MCP app, MCPB and local stdio prototype.